**Q: I keep hearing that people leave Claude Cowork running and come back to finished work. Is there a concrete nonprofit example of that?**

Jay Martin, Marketing and Communications Manager at Montgomery County Food Bank in Texas, described one in the food bank's Claude case study. He left a Claude Cowork session running one evening and returned to a finished donor workflow. In it, a donor's first gift triggers four follow-ups: a thank-you, a one-week survey, a three-month invitation to give monthly and a one-year anniversary note. Martin estimated that building the workflow by hand would have taken about a day. "Claude lowers the barrier between a good idea and not enough time," he said.